**Can someone show me the options for turning on all my personal and project skills in the Claude Agent SDK? I work in both Python and TypeScript.**

Load the `"user"` and `"project"` setting sources so skills from both locations are discovered, and set `skills` to `"all"`. The Python version:

```python
ClaudeAgentOptions(
    setting_sources=["user", "project"],
    skills="all",
    allowed_tools=["Read", "Grep", "Glob"],
)
```

The TypeScript version goes inside the object passed to `query()`:

```typescript
options: {
  settingSources: ["user", "project"],
  skills: "all",
  allowedTools: ["Read", "Grep", "Glob"]
}
```

Python spells the options `setting_sources` and `allowed_tools`, TypeScript uses `settingSources` and `allowedTools`, and `skills` is the same in both. User skills come from `~/.claude/skills/` and project skills from `.claude/skills/`. A prompt such as "Review this PR using our code review checklist" pairs with these options.